A smart-thermostat firmware service written in Go builds cleanly in the agent's sandbox until the agent bumps one library. That library now pulls in a dependency from a small personal domain, and a 404 appears.

Here is what happens in a Claude Managed Agents (beta) cloud environment with `limited` networking. Anthropic keeps a list of well-known public module hosts, such as `github.com`. A module hosted anywhere else gets reduced service, and this includes modules that are only dependencies. `proxy.golang.org` hands back only the versions already in its cache. `sum.golang.org`, the checksum service, answers with a 404, which leaves Go unable to add the module to `go.sum`.

Versions already recorded in `go.sum` require no checksum lookup, so they avoid the 404. For a new entry from a trusted host, the `GOPRIVATE` or `GONOSUMDB` setting stops Go from verifying against `sum.golang.org`.